**How often must the identity token file change?**

*We write a JWT to disk and point `ANTHROPIC_IDENTITY_TOKEN_FILE` at it. Startup works, but later refreshes and process restarts fail with `jti_reused`.*

The file needs a new token before every refresh. In Workload Identity Federation for the Claude API, JWTs with a `jti` claim are single-use by default, and the Anthropic SDK rereads that file each time it exchanges a JWT for an Anthropic access token.

That explains both symptoms. A refresh that finds the same unrotated token presents a spent JWT, and so does a restarted process that sends a token it already exchanged. Each fails with `jti_reused`.

Rotate the file's token well within the lifetime of the minted Anthropic token, so that the file stays ahead of the SDK's refresh schedule.